Calling one version of an email the winner when the data is noisy is a mistake that one of the 12 skills in Brevo Skills – Automations.app is described as avoiding. That same skill picks suitable success measures and lays out the design of A/B tests for email campaigns in Brevo. In this Claude marketplace plugin it goes by the name brevo-ab-testing.